Before any journal entry is posted, qualified financial professionals should review it. That condition is attached to the journal entry help offered by Anthropic's Finance & Accounting plugin, and it applies to all entries rather than to a selected few. The same notice says the help is limited to journal entry workflows and does not amount to financial advice. Both statements appear at the top of the `journal-entry-prep` skill in the anthropics/knowledge-work-plugins repository on GitHub.